Certain setups call for a different route than entering an account ID in Anthropic's portal yourself. Seeking zero data retention (ZDR) or Enterprise Frontier Safeguards (EFS) on Amazon Bedrock? AWS is the starting point for that link. Running a product on Claude in Microsoft Foundry that your customers use? Leave the Azure subscription unlinked, because the Foundry organization is linked for you by your account team at Anthropic. In both cases, skip the standard Verification Portal linking steps.